The live progress pane of the Code Modernization plugin (early access) uses two measures of size. Where the map of the code gave sizes, they are lines. Where the units were read off the tree instead, they are bytes of source. A single file counts for at most 400 KB, so a binary in a test folder does not become the bulk of a system.